**Q: Release verification failed on a Claude Code update. Retry now or wait?**

Check the value in parentheses in the message, which reads `Release verification failed for Claude Code <version> (<reason>). The update was not installed.` If that reason begins with `sidecar_fetch_`, go ahead and rerun the same command, `claude update` or `claude install`, from your shell. For every other reason, leave it for a while and try the same command later. Nothing was installed in either case, and any version of Claude Code you already have still runs. If the message shows up again, whatever the reason value, report the problem and paste in the complete message.